**Q: Could someone show me what a prompt for teaching-style videos looks like? I'm sorting topics by genre with Claude before generating scripts, and I'm stuck on the educational one.**

What you're building is a routing workflow: the topic is categorized first, and a category-specific prompt then generates the script. A sample prompt for the Educational category is:

```
Develop a clear, engaging script about [TOPIC] that transforms complex information into digestible insights using relatable examples and thought-provoking questions.
```

`[TOPIC]` is the placeholder for the user's input. If Claude classifies "Python functions" as Educational, your application substitutes that topic and sends the prompt to Claude. The wording sets the tone for the category by asking for clarity, relatable examples and questions that make the viewer think.